**Q: I'm building an internal dashboard for our scheduled agents. What fields can I expect when I retrieve a Managed Agents deployment?**

A deployment is a configured instance of an agent in the Claude API's Managed Agents beta. A sample 200 response from `GET /v1/deployments/{deployment_id}` contains these top-level fields:

- Identity: `id` (for example `depl_011CZkZcDH3vPqd7xnEfwTai`), `type` (`"deployment"`), `name`, `description` and `metadata`
- What the agent is bound to: `agent`, `environment_id`, `vault_ids`, `initial_events` and `resources`
- Run settings: `schedule`, `budget` and `async_tools` (for example `{"type": "disabled"}`)
- State: `status` (for example `"active"`), `paused_reason` and `archived_at`
- Timestamps: `created_at` and `updated_at`

In that sample, `paused_reason` and `archived_at` are both `null`, `resources` is an empty array and `metadata` is an empty object.